Git repositories and environment variable credentials are off after you install a self-hosted Claude Managed Agents server. Until Git repositories are set up, a session with a `github_repository` resource can't be created. Until environment variable credentials are set up, an `environment_variable` credential can't be created. If your application uses either feature, make the server setting before you create the application's agents.